**Q: I'm mocking the Claude API's service account lookup for a unit test. What are realistic values for the type, role and name?**

The example response for Get Service Account (`GET /v1/organizations/service_accounts/{service_account_id}`, a beta organization endpoint) gives you values to copy. In it, `type` is `"service_account"`, `organization_role` is `"admin"`, and `name` is `"ci-deploy-bot"`. This excerpt shows those three alongside the ID:

```json
{
  "id": "svac_01SDCCSbTxrXDpWc1phhtcfK",
  "name": "ci-deploy-bot",
  "organization_role": "admin",
  "type": "service_account"
}
```

These are sample values from one `BetaServiceAccount` object, and the full example has further fields such as `description` and `created_at`. When you move on to calling the real endpoint, use an OAuth access token with the `org:admin` scope, as Admin API keys are not accepted.